**Whose name is on a project thread's session?**

*Mapping Compliance API data for the new projects experience. Which fields identify a thread, and is everything the project spawns included?*

The project's conversation and each thread run as one or more remote sessions in your Claude Enterprise organization. Each has `product_surface` set to `claude_projects`, the project's ID in `claude_project_id`, the project's owner in `user`, and `agent_id` `null`. A thread running on a user's machine can additionally come back from the local session endpoints, with no field connecting the two records.

Not everything spawned is included. Aside from those on-machine threads, sessions that one of the project's sessions starts for a user are skipped by the `project_ids[]` filter and aren't counted in the project's `chats_count`.